**Q: How did Elation Health go about picking Claude? Which criteria counted?**

Elation Health, which makes an electronic health record (EHR) and billing platform for primary care, evaluated Claude against real primary care workflows and against concrete performance targets for chart intelligence inside the EHR. According to Anthropic's customer story, the decision came down to three things: latency, reasoning quality and safety. The story adds that Claude performed well at following complex instructions, which it describes as essential for supporting physician decision-making while analyzing large amounts of clinical data. After the migration, Claude Haiku 4.5 became the exclusive model behind Clinical Insights, Elation's chart summary feature.